Claude Sonnet 5.6 supports all five levels of the effort parameter, Claude Platform's control for token spending. Start by explicitly setting `medium`, the default, and test the others on your own tasks. At `low`, Claude Sonnet 5.6 spends fewer tokens but checks its work less. When `medium` falls short, try `high` and `xhigh` first, because `max` can consume many more tokens with no gain.